Priya, a product manager, is reviewing test results for an internal Q&A tool and finds a reply marked as failed. Every sentence in it is true, and she suspects that the grader is broken.

The grader may be doing its job. In the end-to-end evaluation recorded in the Claude Cookbook guide "Retrieval augmented generation" (July 2, 2024), Claude 3.5 Sonnet acted as judge and compared each generated reply with a reference Correct Answer. It marked a reply incorrect when the key point of the reference was missing, even though nothing stated was wrong. One reply listed resource efficiency and speed as benefits of prompting. The reference centered on adapting a model to a new domain through context in the prompt, without retraining, so the judge returned `<is_correct>false</is_correct>`. If Priya's grader follows this pattern, she should read its `<explanation>` text and check which central point the reply omitted.